The Square plugin, as its Claude marketplace listing describes it, provides access to Square's commerce platform. Five uses of that access are named: viewing transaction data, managing customer profiles, tracking inventory, processing payments, and analyzing sales patterns. Some of these concern looking at information, such as viewing transactions or analyzing sales patterns, while others are actions, such as processing payments.